Trying every known format and accepting any match is how a fishing-charter marketplace verifies Anthropic access records, since the API responses never state a format. The loop is too generous for records that carry a profile ID.

With the Access Transparency transparency log on Claude Platform (beta, Compliance API), neither the Activity Feed nor the proof endpoints disclose a leaf's version. Only the leaf's own bytes in an entry bundle show it, and a verifier does not need them. It rebuilds the event under each version whose fields include every optional field the event has as a string, under all versions when it has none, and under no others.

```python
if isinstance(event.get("user_profile_id"), str):
    versions = [0x02]          # 0x01 lacks this field
else:
    versions = [0x01, 0x02]    # omitted or null
```

Other JSON values for that field are rejected beforehand. The event verifies when its inclusion proof matches the leaf hash of any one rebuilt entry.